**How do I break Claude Enterprise adoption down by team instead of seeing one company-wide total?**

There are two ways to get a group-by-group view. You can use the Analytics API by group, or you can join the spend CSV to your group mapping, your record of which members belong to which group. The breakdown matters because a high overall count can come from one enthusiastic team. Seeing active members for each group shows whether adoption is spread across the organization or concentrated in one place. It also lets you check a pace goal, which states which groups should be active by when.